**My MCP client announces its capabilities once when it connects and never repeats them. Does that still work in the stateless design?**

It doesn't. SEP-2575, the "Make MCP Stateless" proposal for the Model Context Protocol (created 2025-06-18), removed the initialization handshake where capabilities used to be negotiated a single time. In its place, a client MUST state its capabilities on each request it sends, in the `io.modelcontextprotocol/clientCapabilities` field of the request's `_meta`.

Repeating them means the server always knows which optional features the client can handle for that one transaction, with no earlier exchange to consult. SEP-2575 is a Final proposal preserved for the record, and the current MCP specification holds the authoritative requirements.